A copywriter who is used to detailed briefs attaches a photo of a sneaker and also writes "beige sneaker with suede toe and ripstop body" in the prompt, assuming that more description can only help.

The QuickDesign skill in anthropics/claude-plugins-community says otherwise. Its pre-generation checklist asks, "Is the prose describing things the references already show?" and tells Claude to cut such text and let the references do the work. A reference here is an image attached with `--reference-image` and labeled in order as `@Image1`, `@Image2` and onward.

According to the skill, verbose prose dilutes the reference signal, and describing the product while also passing its photo is listed as a common mistake. The prose should be kept for action and setting. For the product, the prompt points at the label instead:

```
render the held shoe to match @Image2 exactly — replicate textures, stitching, sole color, lace pattern. Do not invent details.
```